Claude for Outlook does not resume by itself after it stops, for example when Outlook closes or reloads its pane. The most recent chat usually returns when the pane opens again, though the last part of it may be missing. Before you send the request again, check what Claude already did, such as moving or flagging emails.